Ravi's Claude Code plugin blocks any shell command that contains the word sudo. During a review, a teammate points out that switching users with `su` slips straight past it. His check looks like this:

```bash
if [[ "$command" == *"sudo"* ]]; then
  echo "Privilege escalation" >&2
  exit 2
fi
```

The plugin-dev hook migration guide in anthropics/claude-plugins-official calls the fix "String Contains → Natural Language". The pattern replaces a bash substring check followed by `exit 2`, run by a command hook, with a sentence placed in a prompt hook, where an LLM evaluates it:

```
"Check for privilege escalation (sudo, su, etc)"
```

The substring test matches one literal string. The prompt names the category, privilege escalation, and lists `sudo` and `su` as examples of it. According to the guide, prompt hooks understand intent, not just literal strings.